"Try It Out: Steerability" is lesson 11 of 13 in "AI Capabilities and Limitations", a course on Claude Academy. Its listed length is 5 minutes. The lesson belongs to the course's Steerability section, where it is paired with the lesson "Steerability" that comes directly before it. The lesson that follows it is "When Properties Collide".